Colibird is a plugin listed in the Claude marketplace. It supplies skills that help Claude Code read a user's Mail, Calendar, Teams, OneDrive, files and Office documents, on either a Mac or a Windows PC. The reading happens through Colibird's own connector, which is called the LMCP connector. One prerequisite applies: the plugin requires the LMCP app.